**I put `metadata` inside `external_user_details` and planned to fill the blanks with "unknown". Reviewing my Claude API user profile payload, is either a problem?**

Both are. `metadata` is sent outside `external_user_details`, as are `access_type` and `name`. The `external_user_details` object holds seven fields: `entity_type`, `country`, `reference_id`, `onboarded_at`, `account_status`, `name_hash` and `email_hash`. Note that `country` means the end customer's country, not yours.

Skip the placeholders. A value in `external_user_details` can be replaced later, but it can never be cleared, so leave out whatever you don't know. In the Python SDK, a request with only two known details looks like this:

```python
client = anthropic.Anthropic()

profile = client.user_profiles.create(
    external_user_details={"reference_id": "cust-8f2a1c", "country": "US"},
)
```